While testing an expense-report app on Claude Opus 4.8, a developer sends identical receipts and identical tool definitions, changing only the `tool_choice` value. Two settings give one input total, and the other two give a total 120 tokens higher.

The difference comes from the tool use system prompt, which the Claude API adds automatically when `tools` is used. Its size depends on the model and on `tool_choice`. The values `auto` and `none` share one count, and `any` and `tool` share another. On Opus 4.8 these are 290 and 410 tokens. For every model with both counts listed, the `any`/`tool` figure is the larger one.

These counts assume that the request provides at least one tool, so `none` with a tool present still costs 290 tokens on Opus 4.8. When no `tools` are provided, `none` adds 0 system prompt tokens.